Only one person at a veterinary clinic chain can administer the Claude Enterprise organization, and she is about to take a month off. A developer proposes a script that promotes the practice manager to cover for her and demotes him again when she returns.

Neither half can be scripted with the Admin API. Invite creation and role updates assign just two roles, `user` and `managed`, so no request makes someone an owner or a membership admin. Those administrative roles are granted in claude.ai organization settings (https://claude.ai/admin-settings). Once the practice manager holds one, the API can no longer modify or remove him, which rules out the automatic demotion too.

The cover arrangement therefore belongs in organization settings. The developer's Enterprise Admin API key with the `write:members` scope remains useful for ordinary staff, such as receptionists and vet techs who hold `user` or `managed`.